**Q: New to MCP here. I made a little tool that just adds two numbers and changes nothing. How do I signal that it's harmless in that sense?**

Set `readOnlyHint` to `true` in the tool's `annotations`. In the Model Context Protocol (MCP) specification, version 2026-07-28, that value in `ToolAnnotations` indicates that the tool does not modify its environment. The default is `false`, so you have to set it yourself.

```json
{
  "name": "calculate_sum",
  "description": "Add two numbers",
  "inputSchema": {
    "type": "object",
    "properties": {
      "a": { "type": "number" },
      "b": { "type": "number" }
    },
    "required": ["a", "b"]
  },
  "annotations": { "readOnlyHint": true }
}
```

The flag is a hint and carries no guarantee about what the tool really does. Clients should never make tool use decisions from annotations sent by a server they don't trust.